Four tickets sit in the queue of a developer at an e-book publisher: automate membership changes, show spending, measure Claude Code uptake, and export a history of activity. All four mention Claude, so a teammate proposes one integration for the lot.

Administering Claude from code means choosing the API by job:

- **Membership changes:** the Admin API manages the organization. It covers members, workspaces and Developer API keys in a Claude Console organization, and members and groups in a Claude Enterprise organization.
- **Spending:** the Usage and Cost Analytics API reports token usage and cost for either kind.
- **Uptake:** the Analytics APIs report Claude Code use, or how people use Claude in Claude Enterprise.
- **History:** the Compliance API, once turned on, reads activity records, plus chats and files in Claude Enterprise.

Each ticket begins with the same step, getting an Admin API key or token as the program's credential.